**Briefing for a product lead: lowering the cost of Claude content moderation by grouping messages**

*The proposal.* Our Python backend currently makes one Claude API call for each classified-ad description it moderates. Ads are published only after a scheduled review. When moderation does not have to happen in real time, grouping is a way to reduce cost: one prompt carries multiple ads, and Claude assesses which ones should be moderated.

*What the request would look like.* Anthropic's batch example uses the call below, where `assessment_prompt` is the string containing the ads, the unsafe categories and the output instructions.

```python
response = client.messages.create(
    model="claude-haiku-4-5-20251001",  # Using the Haiku model for lower costs
    max_tokens=2048,  # Increased token limit to handle batches
    messages=[{"role": "user", "content": assessment_prompt}],
)
```

Two settings matter for planning. The model, `claude-haiku-4-5-20251001`, was picked because it costs less. The `max_tokens` value of 2048 was raised to make room for a batch's worth of output.

*The trade-off you should approve.* Packing more ads into each request can push costs lower, and it might also bring a slight drop in quality. No single group size is right for every product, so the team needs time to experiment before settling on one.

*A limit to keep in view.* Longer replies may require a higher `max_tokens` than 2048. Before raising it, engineers should check how many tokens the selected model can output at most, a figure listed in the "All models" table of Anthropic's documentation.

*Out of scope.* Our live buyer-seller chat needs real-time decisions, so it keeps one call per message.